**Design note: a session inventory for Managed Agents on Amazon Bedrock**

This note describes an internal table fed by List Sessions (`GET /anthropic/v1/sessions`), which is in beta in the Claude API.

**Columns.** A list item has `type` (always `"session"`), `id`, `agent`, `archived_at`, `created_at`, `created_by_me`, `resource_arn`, `resources`, `status`, `title`, `updated_at` and `usage`. The table stores each of them.

**Primary key.** We key on `id`, the unique session identifier, which is prefixed `sesn_` and fits in a 64-character column. We considered `resource_arn`, the ARN (Amazon Resource Name) of the session, because it never changes. It cannot serve as the key, since sessions created without an ARN return null there. It stays as a nullable column labelled "session ARN" so that nobody takes it for an IAM role, which it is not.

**Display name.** `title` is null until set, so the interface falls back to `id`.

**Agent columns.** The `agent` object is reduced in list responses to the agent that the session was created from:

```json
"agent": {
  "id": "agent_011CZkYpogX7uDKUyvBTophP",
  "version": 1
}
```

Those values become `agent_id` and `agent_version` columns. The detail view retrieves the single session when someone needs that session's copy of the agent.

**Targeted refreshes.** Two views refresh without reloading everything:

- The per-agent view sends the `agent_id` query parameter. Its version dropdown adds the integer `agent_version` and stays disabled until an agent is chosen, because the version filter applies only together with `agent_id`.
- The per-store view sends `memory_store_id`, which selects sessions whose resources contain a `memory_store` with that ID.